A chemistry teacher keeps all of her worksheets in one long PDF, and each worksheet runs three pages. She would like separate files to hand out one at a time, without cutting the document apart by hand. The command-line tool qpdf can split a PDF into groups of pages, according to the pdf skill's REFERENCE.md in Anthropic's anthropics/skills repository, which gives this command:

```bash
qpdf --split-pages=3 input.pdf output_group_%02d.pdf
```

The option `--split-pages=3` does the splitting, `input.pdf` is the file to divide, and `output_group_%02d.pdf` is the name pattern for the output. She substitutes her own file for `input.pdf`. REFERENCE.md lists the command among qpdf's advanced features, under complex page manipulation. The file belongs to a skill, which is a folder of instructions, scripts and resources that Claude loads dynamically for specialized tasks.